A game developer wants a side investigation into a physics bug. The investigator has to know everything discussed so far in Claude Code, but he doesn't want dozens of file reads and test runs piling up in the conversation where he is designing the next level.

A Claude Code fork matches both wishes. A fork is a subagent that inherits the conversation so far, and its input and output work differently from each other.

On the input side, the fork sees the same system prompt, tools, model, and message history as its parent conversation. The developer doesn't need to brief it on the bug.

On the output side, the fork's own tool calls stay out of the parent conversation, and only its final result comes back. He types `/subtask` followed by the investigation task (or `/fork` when agent view is turned off) and later receives just the findings.